**Retrieving web content for an LLM over MCP**

Web content can be retrieved and converted into a form that a Large Language Model (LLM) uses efficiently through a Model Context Protocol (MCP) server. Of the seven current official MCP reference servers, the one that handles both the retrieval and the conversion is Fetch. Anyone who wants to read its implementation will find it on GitHub at `modelcontextprotocol/servers`, inside `src/fetch`.